A terminal assistant for amateur astronomers prints Claude's streamed answer but drops every event that isn't plain text, so users never see which lookup produced a claim. With the web search tool in the Claude Messages API, a streamed turn has a fixed order that the parser can follow:

```sse
event: content_block_start
data: {"type": "content_block_start", "index": 1, "content_block": {"type": "server_tool_use", "id": "srvtoolu_xyz789", "name": "web_search"}}

event: content_block_delta
data: {"type": "content_block_delta", "index": 1, "delta": {"type": "input_json_delta", "partial_json": "{\"query\":\"next visible comet\"}"}}

// Pause while search runs

event: content_block_start
data: {"type": "content_block_start", "index": 2, "content_block": {"type": "web_search_tool_result", "tool_use_id": "srvtoolu_xyz789", "content": [{"type": "web_search_result", "title": "Comet guide", "url": "https://example.com"}]}}
```

First a `content_block_start` event opens the `server_tool_use` block. The query text follows in a `content_block_delta` event, as an `input_json_delta` holding `partial_json`. After the pause, another `content_block_start` delivers the `web_search_tool_result` block, and Claude's cited answer comes next. The assistant pairs results with their query by matching `tool_use_id` to the earlier `id`.